**Q: Who has to do what before an agent in self-hosted Claude Managed Agents can authenticate to our MCP server? Three teams are pointing at each other.**

The work splits along the path of a workload authorization grant, which is how the agent gets an access token for an MCP server. The self-hosted deployment signs the grant and trades it at an OAuth authorization server for the token.

The authorization server's administrator sets up trust in the deployment, using an issuer URL and key set obtained from the deployment's operator. The MCP server's owner publishes metadata and checks each token before acting on a request. The operator supplies the deployment's details and receives the authorization server's exact issuer URL, token endpoint, scope names, and any client ID in return.